A programming instructor projects Claude Code onto the classroom screen. He would like to reformat some of the assistant's replies as they appear, and keep others off the screen so that students try an exercise before reading an answer.

The feature that fits is a hook event added in Claude Code 2.1.152, named `MessageDisplay`. A hook is user-supplied logic that Claude Code runs when a named event occurs. Hooks on `MessageDisplay` act on assistant message text as it is displayed, and they can do two things with it: transform the text or hide it.

The instructor therefore writes a hook for the `MessageDisplay` event. To reformat a reply, the hook transforms the text. To keep a reply off the projector, the hook hides it. The event was introduced in 2.1.152, so his installation needs that version or a later one.